What should go on the test checklist when a note-taking app lets people register through its Claude connector? The developer worries that a returning user could end up in a second, empty account.

For sign-up from your connector, a beta feature of Signing in with Claude, three runs on the connector's claude.ai test page cover this:

1. **New user.** Click **Connect**, then **Continue with Claude** in Claude's dialog box, and complete the connection. The pages should match those on the test server.
2. **Returning user.** Log out of the product, click **Test again**, then **Continue with Claude**, and complete the connection.
3. **Login page.** Log out again, click **Test again**, then **Use a different login**. The product's login page should appear. Click its Claude sign-in button and complete the connection.

Runs 2 and 3 should both reach the account created in run 1.